The setup token and the connect token of a Claude Enterprise MCP tunnel are not interchangeable. With a setup token, the tunnel stack's setup component can add, view, and revoke the tunnel's certificate authorities (CAs), and an Owner revokes that token when setup is over. With a connect token, a tunnel client connects to the tunnel and receives its requests. Renewing it takes two people's steps: an Owner creates a new connect token, and you replace the old one with it.